**Q: If agents make the build phase much faster, what breaks elsewhere, according to Anthropic's AI-native SDLC playbook?**

Three things become true, the playbook says, once building runs faster than the traditional software development lifecycle (SDLC) allows for. First, the bottleneck moves to the steps on either side of build, mainly plan, review/test and deploy, because those still run at human speed. Second, the controls stop matching reality: reviewing each line by hand made sense when a person had written it, but it can't keep up once agents write most of the diff. Third, governance costs increase, since exceptions still route through meetings and committees that meet weekly or monthly. Human-speed stages keep their length while build collapses to hours.